**Q: We have two email domains, one on Okta and one on Google Workspace. Can both go under a single Claude organization for SSO?**

Not with that arrangement. One Claude organization (Team, Enterprise or Claude Console) can verify several domains for single sign-on, so having two domains is fine in itself. The limit is on the Identity Provider (IdP), the service that handles company logins: every verified domain in the organization has to be managed through the same one. Verifying domains from separate IdPs within one organization isn't supported, which rules out one domain on Okta and the other on Google Workspace. If a single IdP managed both domains, you could verify both.